The eval script for a Claude-based furniture assembly helper gathers every graded answer in a list and saves one big JSON file at the very end. Last night an unhandled exception on the second-to-last case left nothing on disk. The hill-climbing workflow in the Claude API skill (`/claude-api hillclimb`), which reruns a fixed eval after each change to an app, lays out results differently. Each round's directory, such as `baseline/` or `v1/`, has a `results.jsonl` file with one JSON line per case per rep, where a rep is one repeated run of a case. The runner appends each line as its case completes, so a crash doesn't lose finished work. With two reps, one case produces two lines:

```json
{"prompt_id": "case_17", "rep": 0, "grade": {"pass": 1}}
{"prompt_id": "case_17", "rep": 1, "grade": {"pass": 0}}
```